**Design note: a maintenance tool for agent memory**

Our agents run on Claude Managed Agents and share a memory store, a workspace-scoped collection of small text documents ("memories") that outlives any one session. We want an internal tool, written with the Python SDK, that works on those documents directly through the API. The host-side methods under `client.beta.memory_stores.memories` (`list`, `retrieve`, `create`, `update`) fit the three jobs we have: reviewing what agents saved, fixing wrong entries, and seeding a store out-of-band. Memory stores are a public beta, and the SDK attaches the `agent-memory-2026-07-22` header to these calls itself.

**Browsing.** The tool calls `list` and passes `depth`, which bounds the tree walk, so reviewers do not have to traverse the entire hierarchy at once.

**Seeding.** New reference material is written by path, with the store ID as the first positional argument:

```python
mem = client.beta.memory_stores.memories.create(
    store.id,
    path="/preferences/formatting.md",
    content="Always use tabs, not spaces.",
)
```

The tool keeps `mem.id` afterwards, since later changes need it.

**Editing.** Existing documents change through `update`, which locates its target by `mem_...` ID instead of by path and can alter `content`, `path`, or the two at once. Because agents may be writing during an edit, every content change includes a `precondition` of type `content_sha256`, the only type available, holding the hash the reviewer last read:

```python
client.beta.memory_stores.memories.update(
    mem.id,
    memory_store_id=store.id,
    content="CORRECTED: Always use 2-space indentation.",
    precondition={"type": "content_sha256", "content_sha256": mem.content_sha256},
)
```